# Exercise: write the next request

Each problem shows a paused response from Resumable Messages (beta, header `resumption-2026-10-08`), the Claude API feature that continues one assistant turn across requests. Work out the follow-up request before reading the answer.

**Setup.** The opening request asked `claude-opus-5-6` for a 20,000-word guide to SQL indexes with `max_tokens=32768` and `"resumption": {"type": "enabled"}`. It had no token, because nothing had paused yet.

**Problem 1.** The model finished a `thinking` block and reached `max_tokens` inside a `text` block. The relevant fields:

```json
{
  "content": [{ "type": "thinking", "thinking": "", "signature": "EqQBCgIYAhIM..." }],
  "incomplete_content": [{ "type": "incomplete_text", "text": "An ind", "citations": null }],
  "stop_reason": "max_tokens",
  "stop_details": {
    "type": "max_tokens",
    "resumption": { "type": "available", "token": "Er0BCkYIBxgC..." }
  }
}
```

*Answer.* Append an `assistant` message that holds the `thinking` block alone. Keep the beta header and send `"resumption": {"type": "enabled", "token": "Er0BCkYIBxgC..."}`.

**Problem 2.** Suppose the first response paused earlier, with an `available` token and an empty `content`. What changes in `messages`?

*Answer.* Nothing. With no complete block in the turn, the token is the only addition. The Python SDK pattern handles this case with a guard:

```python
if paused.content:
    messages.append({"role": "assistant", "content": paused.content})
```

**Problem 3.** The request from Problem 1 completes the `text` block. Should the client put "An ind" in front of the new text?

*Answer.* No. The finished block arrives in `content` whole, with the words from before the pause and those after it. The client never joins two parts of a block.